A marketing agency builds its own add-ons for Claude Enterprise, and a developer uploads each new build manually after release. He wants the build pipeline to publish it and decide which build colleagues get.

The Plugins API handles this through an Enterprise Admin API key. What the key may do is set by its scopes, which are named permissions. `write:plugins` allows uploading plugins and versions, choosing which version members are served, changing installation settings, and deleting plugins. Deletion extends to members' personal plugins, so a cleanup step in the pipeline should target its plugins precisely.

The companion scope, `read:plugins`, reads plugins and their settings and downloads plugin files. If the pipeline inspects the existing settings before publishing, or saves a copy of the current files, the key needs `read:plugins` together with `write:plugins`, because the write scope doesn't cover read endpoints.